**Review Notes: Three Draft Claude Skills**

A skill is written guidance that Claude opens when a job matches it. These notes compare three loose drafts with the well-scoped versions in Claude Academy's AI Fluency for Scientists (beta) course.

**Draft 1:** "Summarize what the reviewers want."

A summary is hard to compare with the letter. Use this wording:

```
Split this decision letter into a table with one comment per row, word for word, numbered R1.1, R1.2 and so on. Group the comments that ask for the same thing, and mark each one as new analysis, a text change or a rebuttal. Leave an empty column for my response.
```

Verbatim comments can be checked against the original, and sorting long text is something an AI does well.

**Draft 2:** "Write my methods."

Nothing here limits the scope or the inputs. Replace it with:

```
Turn these bench notes into the methods paragraph for this one assay. Use only what is written, and list what is missing.
```

You write such a paragraph for every assay, and restricting the draft to your notes gives you something to check it against.

**Draft 3:** "Tell me who does what after the meeting."

The draft names no fields and says nothing about gaps. The tighter version reads:

```
From these meeting notes, list each action, its owner and its due date. Write "unassigned" rather than guess.
```

An AI is good at pulling items out of messy notes, and an attendee can recognize what is missing from the list.